**I opened the SKILL.md for `investigation-summary` in Anthropic's claude-for-legal repo, and it's very short. Where are the actual rules for what gets removed for each audience?**

They live in a different skill. In the Employment Counsel plugin (`employment-legal`), the detailed audience-stripping rules and the summary templates are kept in a reference skill named `internal-investigation`. The `investigation-summary` skill, which drafts HR, leadership or outside counsel summaries from a privileged investigation memo, tells Claude to load `internal-investigation` before doing substantive work. Its first instruction also names the part to use: Claude is to run Mode 5 of that reference skill, which is labeled "Audience summary".